The nightly inventory job at a retail chain started rejecting a record. Lucía, who wrote it, had added a check that every identifier in a Claude Tag Bundle's list must begin with the same prefix. The rejected entry turned out to be one that a teammate had added in claude.ai.

Her job calls the Claude API's beta Get Bundle Plugins endpoint, `GET /v1/organizations/claude_tag/bundles/{bundle_id}/plugins`, which returns the identifiers of the Plugins a Bundle holds in an array named `plugin_ids`. Each entry starts with `plugin_`, as in `plugin_01JyHfbRkZvD1gW7oTqXc3Ne`, with one exception: an entry added in claude.ai can have another form.

Lucía's check is therefore too strict. She should accept any string found in `plugin_ids` and store it unchanged, without discarding or failing on entries that lack the `plugin_` prefix.